A wrapper script for a library-catalog research agent on Claude Fable 5.2 treats the setup test as simply pass or fail. The developer wants the failure message to say what to investigate.

The test is `drop_block_probe.py --self-test`, which verifies preserved thinking, the API check that a `thinking` block's earlier conversation came back unchanged. It creates a block, replays it honestly, then replays it with the first user message edited. It can fail in two ways with opposite meanings:

- **The edited replay shows no drop.** The check isn't running for this request. The probe prints `NOT WIRED` and exits 1, and any later number would be meaningless.
- **The honest replay shows a drop.** Something in the probe's path, such as a proxy, an SDK middleware or a serializer, is already editing the history.

Either result means measurement stops until the cause is found. Both responses should be recorded in the migration report.